**Q: Copy-paste bug? In the Claude Platform MCP tunnel compose file, the `setup` service uses an image named `mcp-proxy`.**

That is intended. In the programmatic access compose file for MCP tunnels (research preview), `setup` and `mcp-proxy` share one image, pinned to the same SHA-256 digest. Three settings distinguish `setup`:

```yaml
setup:
  image: us-docker.pkg.dev/anthropic-public-registry/images/mcp-proxy@sha256:d243d30642d39857a0579e465cb3b9bf3ae7c1141e83143bb6856777a31467a5
  entrypoint: ["/setup"]
  volumes:
    - ./data:/data
  profiles: ["setup"]
```

The entrypoint is overridden to `/setup`. The `./data:/data` mount has no `:ro` suffix, whereas the proxy mounts the same directory as `./data:/data:ro`. The service also sits in the `setup` profile, and you run it with `docker compose run --rm setup`. The excerpt leaves out the service's command, environment and hardening lines.